**v2.1.260 and `task output swap refused`**

Claude Code v2.1.260 is the version to reach if you see `task output swap refused`, the Bash tool result meaning that the path to a command's output file failed Claude Code's check for links or moved directories. Releases earlier than v2.1.260 sometimes displayed this message even when no link or moved directory was present. Upgrading to v2.1.260 or later is one of the fixes; restarting with `CLAUDE_CODE_TMPDIR` set to a fresh directory is another.